`MyDelegate` is the delegate class in the Windows video rendering example of the Zoom plugin's Video SDK skill (`partner-built/zoom-plugin` in `anthropics/knowledge-work-plugins`). It derives from `IZoomVideoSDKDelegate`, the interface whose callbacks it overrides, and it owns a `VideoCanvasManager`, the helper class that creates video windows and subscribes them. The constructor builds the manager from the parent window `HWND` and the `IZoomVideoSDK*`, and the destructor deletes it.

```cpp
class MyDelegate : public IZoomVideoSDKDelegate {
private:
    VideoCanvasManager* m_videoManager;

public:
    MyDelegate(HWND parentWindow, IZoomVideoSDK* sdk) {
        m_videoManager = new VideoCanvasManager(parentWindow, sdk);
    }

    ~MyDelegate() {
        delete m_videoManager;
    }

    // ... other callbacks
};
```